A data analyst built a spreadsheet showing which roles can use chat by counting rows whose action is `chat`. One role shows up as having almost nothing, though its members use the product daily. The Anthropic Terraform provider's documentation for the `anthropic_rbac_role_permissions` data source (public beta) warns about this case: a consumer enumerating a role's per-feature grants should treat a blanket row as granting every product-feature entitlement it covers, or it will under-report the role's effective access.

The blanket rows are `capability_access_all` (every product-feature entitlement except `inference_hooks_inspection`) and `capability_access_all_ga` (the stable-feature subset at permission-check time). She can find them first and then expand them in her report:

```hcl
data "anthropic_rbac_role_permissions" "role" {
  rbac_role_id = var.rbac_role_id
}

output "blanket_rows" {
  value = [
    for p in data.anthropic_rbac_role_permissions.role.items : p.action
    if contains(["capability_access_all", "capability_access_all_ga"], p.action)
  ]
}
```